**`claude remote-control` trust behavior in earlier Claude Code versions**

`claude remote-control`, which starts Remote Control server mode, handled workspace trust differently in older releases. Before v2.1.284, it never asked whether to trust the directory, even when run in a terminal. Before v2.1.214, running it in the home directory produced the generic message telling you to run `claude` there first and accept the workspace trust dialog. That advice can't succeed in the home directory, because trust for it is never saved.